A new contributor has changed a chart component and wants to check his work before opening a pull request. He looks for a test suite and also wants to see the built version running instead of the development servers.

The copilot-kit-ag-ui quickstart, a finance assistant chat app in the anthropics/claude-quickstarts repository, has no tests. Changes are verified by running the app. Three commands help:

```sh
npm run typecheck
npm run build
npm start
```

`npm run typecheck` covers both workspaces. `npm run build` builds the frontend to `web/dist`. `npm start` runs the server without watch and serves `web/dist` if that folder is present, so building first lets the Express server deliver the frontend. He can then ask the assistant a question and look at the chart he changed.